On rollout morning, a records clerk tries to link her Microsoft account to Claude and sees `AADSTS65001`. Several coworkers report the same code, although the administrator is sure every permission was added to the app.

Adding permissions and approving them are separate actions for the Microsoft 365 connector for Claude Desktop in Claude for Government. Until the approval is done, members see Entra error `AADSTS65001` at sign-in. On tenants that let members approve permissions themselves, each member gets a consent prompt instead.

The fix is on the Entra app's **API permissions** page. Someone with the **Cloud Application Administrator**, **Application Administrator**, or **Global Administrator** role selects **Grant admin consent for {your tenant name}** and confirms. This approves the permissions once for every member of the Microsoft tenant, so individual members are not asked to approve them again when they sign in.